An audit viewer that Samir built for his team's coding agent lists the tools gained during summarized history. It assumes each one has a custom name and input schema, so it broke on a text editor entry.

In the beta Messages API under compact-2026-09-04, a `compaction` block (a summary replacing earlier messages) reports tool changes in `tool_changes`. A `tool_addition` entry there may hold a `tool_definition`, whose `definition` is a `BetaResponseToolUnion`. A custom tool is only one member of that union. The others are bash, code execution, browser toolset, computer use, computer toolset, memory, text editor, web search, web fetch, advisor, tool search (BM25 or regex), MCP toolset and wait tool definitions.

Samir's viewer should handle each kind separately. The `definition` is the tool as it was sent, shaped like a `tools` entry without `cache_control`, and it goes back unchanged with the block.